Covering "everything under *Confidential*" in the Claude Office add-in can't be done with the parent label's GUID, since files hold the GUID of their Microsoft Purview sublabel instead. The admin enumerates every sublabel GUID. Future sublabels can be caught, in files that carry the label's name, by matching the start of Office's composed name `"Parent - Sublabel"`. Keeping the ` - ` in that prefix prevents a false match on a label like *Confidentiality Waiver*. In `access_policies`, the extra identifier is `{ "type": "mip_label_name", "startsWith": "Confidential - " }`.